A trail-running coach bot on Claude Sonnet 5.6 is three turns in, with thinking blocks 1, 2, and 3, when the runner reports a different race distance. The developer has three ways to pass that along, and the prefix check, which compares the content before each returned thinking block on models with preserved thinking, treats them differently:

| Approach | Thinking 1 | Thinking 2 | Thinking 3 | New thinking 4 |
| --- | --- | --- | --- | --- |
| Append message 4 | valid | valid | valid | valid |
| Change turn 2's message | valid | invalid | invalid | valid |
| Change `system` or `tools` | invalid | invalid | invalid | valid |

Only appending keeps every block valid. Editing `system` or `tools` costs the most, because both come before all three existing blocks.